**Q: Another team wants our AWS role in their Claude Tag channels, so I tried connecting it in their bundle too. The dialog says "This role is already connected in the bundle" and names ours. I thought roles could be reused across bundles?**

They can't. In Claude Tag's **Federated agent access**, an AWS role can be connected in only one bundle, and the same rule covers an authorization server's token endpoint. To use the connection in more channels, apply the bundle that already holds it in more places instead of connecting it a second time. If you want the role to move, delete the connection from its current bundle, then connect it again from its own dialog and pick the new bundle.